An administrator at a design agency, Leon, blocked every GitHub address at the company proxy. He then notices Claude successfully calling a tool whose name begins with `mcp__github__` and wonders how the call got through.

Blocking GitHub hosts at the self-hosted Agent Proxy (public beta), whether with Claude Tag bundle rules or with a request hook, doesn't remove all GitHub access from Claude Code sessions. They can keep some of it through Anthropic. More can stay open on two kinds of runner: one that uses Anthropic-managed git, the git access that claude.ai sets up for a session, and one that registers directly with Anthropic. Calls to the built-in GitHub tools, which carry the `mcp__github__` prefix, are one example.

Leon should check whether the runner behind that session falls into either group, since his host blocks alone don't cover this route.